**Right now we only learn that our CMEK key was disabled when Claude API calls start failing. Can we hook this into our alerting?**

You can, with organization webhooks, which are in beta on the Claude API. An organization that has them can get an event after someone disables a customer-managed encryption key (CMEK) or removes Anthropic's access to it. A second event arrives when the key works again, which suits opening and closing an alert.

Don't make webhooks your only signal, because there are cases in which no encryption key event is sent. Keep watching request failures too: while the key is disabled, Messages API requests in a workspace that uses it return a 400 error with the code `cmek_key_disabled`.